**A conversation about counting Bundles**

Priya was handing the Slack audit over to Tomás. Their organization is on Claude Enterprise, which the beta Claude Tag API requires.

**Tomás:** List Bundles returned nine Bundles. So we have nine named sets of access, the connectors and repositories that Claude can use?

**Priya:** We have nine that the API shows. It leaves out Bundles that Claude Tag manages. When Claude Tag creates a Bundle for a channel, that one is managed, and it won't be in your list.

**Tomás:** I read every page, though. `next_page` was `null` on the last one.

**Priya:** Then you have the complete response, which still isn't the organization's full set. Pagination and omission are separate problems.

**Tomás:** What else gets omitted?

**Priya:** Three kinds of object. Managed Bundles are one. Slack channels that aren't set up are the second. The third is Enterprise Grid workspaces that aren't set up.

**Tomás:** At least for the nine I can see, I know their reach. This one has a single target, so it's barely used.

**Priya:** A target is an attachment to a channel or a workspace, and a workspace target also covers that workspace's channels, so check which type it is. Even then, the length of the list says little. That Bundle could also be attached to our Slack defaults, the organization-wide values set in claude.ai, or to a rule that attaches it to channels by name. The API shows neither attachment.

**Tomás:** And a Bundle with zero targets?

**Priya:** Same reasoning. Zero means no channel or workspace attachments came back. Open claude.ai before you describe it as having few attachments or none.